On a single host managed with Docker Compose, a podcast network runs the services linking Claude to its episode-publishing tools. Those services can open connections anywhere, and the tool server offers every function the developer ever wrote, including several the assistant never needs.

Both should shrink. In an MCP tunnel on Claude Platform (research preview), two components of the stack, the proxy and cloudflared, should be able to reach only the destinations listed in the MCP tunnel network requirements. On Docker Compose this is enforced with host firewall rules, and a Kubernetes deployment uses NetworkPolicy for the same job. Scope is the second limit: each MCP (Model Context Protocol) server behind the tunnel should expose only the tools and data required for its purpose. The podcast team adds the firewall rules and drops the unneeded functions.